**"Multi-Script Workflow" example (`commands/release.md`)**

"Multi-Script Workflow" is an example Claude Code plugin command in Anthropic's plugin-dev command-development skill. It takes a version as its first argument, `$1`, sets `allowed-tools: Bash(*), Read`, and runs plugin scripts sequentially in four numbered steps using inline bash:

```markdown
**Step 1 - Pre-release validation:**
!`bash ${CLAUDE_PLUGIN_ROOT}/scripts/pre-release-check.sh $1`

**Step 2 - Build artifacts:**
!`bash ${CLAUDE_PLUGIN_ROOT}/scripts/build-release.sh $1`

**Step 3 - Run test suite:**
!`bash ${CLAUDE_PLUGIN_ROOT}/scripts/run-tests.sh`

**Step 4 - Package release:**
!`bash ${CLAUDE_PLUGIN_ROOT}/scripts/package.sh $1`
```

Claude is then asked to report failures or warnings, artifact location, test results, next deployment steps and a rollback plan if needed.